Kwame put rules that block build output into the configuration file at the top of his monorepo, then added a small file in `packages/api/` holding only sibling access. He assumed the package file would extend the top one, the way his linter configuration does.

Claude Code settings don't work that way in a monorepo. Each subdirectory's `.claude/settings.json` must be self-contained rather than layered on a root settings file. Everything that sessions started in `packages/api/` need has to be in `packages/api/.claude/settings.json`, so Kwame writes the deny rules there alongside the sibling access:

```json
{
  "permissions": {
    "additionalDirectories": [
      "../shared"
    ],
    "deny": [
      "Read(./**/dist/**/*)",
      "Read(./**/build/**/*)"
    ]
  }
}
```

He keeps the root copy of the deny rules too, because worktree sessions use the worktree root as their working directory and pick the rules up from the root `.claude/settings.json`.